Every Monday, a wedding planner named Devon copies email threads and vendor notes into Claude so that it knows enough to help him. He is tired of the routine and wonders whether any training is meant for people with this habit.

The webinar "Connectors: put Claude to work in the tools you use every day," from Anthropic and its partner Andela, names him as its audience. Its invitation reads: "If you copy and paste into Claude to give it context, this session is for you." A connector links Claude to a tool that a person already uses, such as email, calendar, files or chat. The session, scheduled for December 18, 2026, shows two things that connectors do. They bring into Claude the context that Devon now pastes by hand, and they let Claude take action.